**Q: Procurement offers us AWS, Google Cloud or either flavor of Foundry. The agent needs Claude Mythos 5 plus a task budget. Which options survive?**

Google Cloud and one of the two Foundry hostings survive. Task budgets (beta) list Claude Mythos 5, Claude Mythos 5.1 and Claude Mythos 5.2 on Claude Models on Google Cloud, whether Anthropic managed or Google managed, and on Microsoft Foundry (hosted on Anthropic). The Claude API lists all three as well, if a direct integration is allowed.

Cross off Claude Platform on AWS and Microsoft Foundry (hosted on Azure), since neither lists any Mythos model for this feature. A task budget is an advisory token total for a whole agentic loop, set through `output_config.task_budget` in the Messages API with the `task-budgets-2026-03-13` header.